At a logistics company, every Slack channel gets answers from `@Claude` except the one the dispatch team uses. Tunde, the Claude admin, suspects that this channel was left on the old setup, where each person linked their own account.

The fix is the **Claude Tag version** setting, which chooses between Legacy (the retired earlier Claude in Slack) and New (Claude Tag). Tunde goes to **Claude's access > Channels** at `claude.ai/admin-settings/claude-tag?access=channels`, opens the dispatch channel's page, selects the **Advanced** tab and sets **Claude Tag version** to **New**. The same steps apply to a whole workspace. If the channel inherits the setting, he changes it on the workspace's page instead.

A Team plan organization with the single **Respond in channels** switch has no **Claude Tag version** controls and nothing to migrate.